**Q: Interrupted a long multi-agent run in Claude Code. Start from scratch?**

That depends on which mechanism was running the task:

- **Workflow** (a JavaScript script the runtime executes to orchestrate many subagents): resumable in the same session.
- **Subagents** (workers Claude spawns): an interruption restarts the turn.
- **Skills** (instructions Claude follows): an interruption restarts the turn here as well.
- **Agent teams** (a lead agent supervising peer sessions): the teammates keep running.

So if the run was a dynamic workflow, you can pick it back up, with the condition that you do it in the session where it was running. Workflows are available on all paid plans, and on Pro they're turned on from the Dynamic workflows row in `/config`.